Paul administers a large Claude for Government organization and likes giving each reporting tool its own credential. After many replacements, he has lost track of how much room is left and wonders whether the old, cancelled ones use it up.

These credentials are admin API keys, which give scripts read-only access to audit events, usage reports, or both. One organization can hold at most 50 active keys. The cap is shared: a key set to **Compliance activity feed**, a key set to **Usage and cost reports**, and a key set to both each count toward the same 50.

Revoked keys are left out of the count. If Paul has 50 active keys and needs another, he can open **Settings > Admin API keys** in the organization admin portal and revoke one that no tool uses, keeping in mind that revoking can't be undone.